# Worked example: running a server's prompt template with the Anthropic Python SDK

A local Model Context Protocol (MCP) server, started over stdio, publishes a prompt named `release-notes`. The goal is to send that prompt's messages to `claude-opus-5-6`.

The Anthropic Python SDK includes client-side MCP helpers in its `mcp` extra. On Python 3.10 or later, run `pip install "anthropic[mcp]"`. All four helpers come from `anthropic.lib.tools.mcp`: `async_mcp_tool`, `mcp_message`, `mcp_resource_to_content` and `mcp_resource_to_file`. This task needs `mcp_message`, which turns one MCP prompt message into Claude API message format.

```python
import asyncio

from anthropic import AsyncAnthropic
from anthropic.lib.tools.mcp import mcp_message
from mcp import ClientSession
from mcp.client.stdio import StdioServerParameters, stdio_client

client = AsyncAnthropic()


async def main() -> None:
    server_params = StdioServerParameters(command="mcp-server")
    async with stdio_client(server_params) as (read, write):
        async with ClientSession(read, write) as mcp_client:
            await mcp_client.initialize()
            prompt = await mcp_client.get_prompt(name="release-notes")
            response = await client.beta.messages.create(
                model="claude-opus-5-6",
                max_tokens=1024,
                messages=[mcp_message(message) for message in prompt.messages],
            )
            print(response)


asyncio.run(main())
```

The list comprehension applies the helper once per message. The same step in another Anthropic SDK uses one of these calls:

- One message as the argument: Go `mcp.ToMessage(message)`, PHP `BetaMcp::message($message)`, Ruby `Anthropic::Mcp.message(message)`.
- Several messages as the argument: TypeScript `mcpMessages(messages)`, C# `BetaMcp.Messages(messages)`, Java `BetaMcp.mcpMessages(messages)`.